**I limited the server to a name prefix on AWS. Does the same trick work on every secret manager?**

On all but one. The general rule for a self-hosted Claude Managed Agents server is a single identity, confined to the name prefix that you reserved for the server's vault credential secrets. The archive's `iam/` directory has one file for each of the four secret managers: AWS Secrets Manager, Google Cloud Secret Manager, Azure Key Vault, and HashiCorp Vault.

Azure Key Vault is the exception. An Azure role applies to an entire key vault and can't be narrowed to a prefix. The deployment therefore gets a key vault of its own, and that key vault must use Azure role-based access control. Keep in mind that the one identity reads the whole prefix, so two groups that must not reach each other's credentials need separate deployments.